# Design note: paginated list responses from our MCP server

**Context.** Our Model Context Protocol (MCP) server exposes a large collection of resources. MCP supports pagination for list operations with potentially large result sets, so the server can return smaller chunks and avoid sending everything in one response. This note targets specification version 2026-07-28.

**Model.** We will not expose page numbers, because MCP pagination is cursor-based. A cursor is an opaque string token standing for a position in the result set. The server issues it and the client returns it.

**Response shape.** Our response is what starts pagination. It holds the current page of results, and it adds the optional `nextCursor` field when more results exist. The field belongs inside `result`, beside the items:

```json
{
  "jsonrpc": "2.0",
  "id": "123",
  "result": {
    "resultType": "complete",
    "resources": [...],
    "nextCursor": "eyJwYWdlIjogM30=",
    "ttlMs": 300000,
    "cacheScope": "public"
  }
}
```

On the last page no further results exist, so we leave `nextCursor` out.

**Cursor quality.** The specification gives servers two recommendations at SHOULD level, and we adopt both. Servers SHOULD provide stable cursors, and they SHOULD handle invalid cursors gracefully.

**Errors.** When a request arrives with a cursor that is invalid, the outcome SHOULD be an error with code -32602 (Invalid params). Our handler returns that code, and a test sends a made-up cursor to confirm it.